**Does Anthropic have a skill for making posters and artwork with Claude?**

Yes. The canvas-design skill lives at `skills/canvas-design/SKILL.md` in Anthropic's GitHub repository anthropics/skills. A skill is a folder of instructions, scripts and resources that Claude loads dynamically for specialized tasks. This one is meant for creating beautiful visual art in .png and .pdf documents using design philosophy. Its description states when it applies: "You should use this skill when the user asks to create a poster, piece of art, design, or other static piece." The trigger is a static visual piece, and the finished artwork comes out as a .png or .pdf file.